**Confirming that a session received the console's settings**

An admin who wants evidence that Enterprise Admin Console settings reached a Claude Code session can look in the organization's OpenTelemetry collector. The record to find lists `remote` among its `managed_settings.sources` and has `startup` as its `managed_settings.trigger`. Its body is `claude_code.managed_settings_resolved`. Whether a managed hook was then loaded is reported by a separate event, `claude_code.hook_registered`. A session that sends no telemetry produces neither record.